**A PowerShell hook's script path is missing the project root**

If the script path in a Claude Code PowerShell hook on Windows comes out with no project-root prefix, check how the variable was typed. A value of `$null` where the root should be is what PowerShell produces for the bare `$CLAUDE_PROJECT_DIR` spelling, which should never be used in these hooks. Either `${CLAUDE_PROJECT_DIR}` or the `$env:` form shown here avoids the problem:

```json
{
  "type": "command",
  "shell": "powershell",
  "command": "& \"$env:CLAUDE_PROJECT_DIR\\.claude\\hooks\\check.ps1\""
}
```